**HIPAA-ready organizations and import into Claude Desktop on 3P**

A HIPAA-ready claude.ai organization can't turn on member data export, the setting that lets members export their own history. Both ways of importing claude.ai chats and projects into Claude Desktop on third-party (3P), signing in to claude.ai and choosing a downloaded file, need that setting, so neither works for its members. They can still import tasks and Code sessions already on their computer, provided the administrator hasn't set `allowedOrganizationUuids` under `claudeAiImport`.